**Why a routing eval was set aside when comparing support-desk designs**

A single loop has no route to grade, so an eval of the router's first pick cannot compare it with a router-and-subagents design. On that reasoning, the 2026-10-09 plan for the as-tool example run in Anthropic's single-agent-loop-kit support-desk example compared designs by task completion on `evals/golden.jsonl` instead. The file it left untouched was the 8-input check of which subagent the router chooses first, which also lacked a runner: `evals/routing_accuracy.jsonl`.